**Group setting precedence, even against `required`**

A group installation setting on an organization-owned Claude Enterprise plugin takes the place of the organization-wide value for that group's members. The two are not combined, and the stronger value does not automatically win. If the organization-wide value is `required` and a Pilot group holds `available`, Pilot members get `available`. To move the plugin from the pilot to the whole organization through the Plugins API, set the organization-wide value first and remove the group's setting afterward.